Private Directory is a four-operation tag in the Zoom Phone API, as listed in the Phone reference of the Zoom plugin in Anthropic's knowledge-work-plugins repository. On `/phone/private_directory/members`, GET lists the members (`listPrivateDirectoryMembers`) and POST adds members (`addMembersToAPrivateDirectory`). An individual member is identified by extension ID at `/phone/private_directory/members/{extensionId}`, where PATCH updates the member (`updateAPrivateDirectoryMember`) and DELETE removes the member (`removeAMemberFromAPrivateDirectory`).